**Does the last step of the clinical-trial-protocol skill write any new protocol text? I assumed it filled in whatever the earlier steps left out.**

It does not. In the clinical-trial-protocol skill, a Claude Code skill in the anthropics/healthcare GitHub repository, Step 5 (Concatenate Final Protocol) is a simple concatenation step, and no content generation occurs in it. Every part of the protocol was produced earlier, in Steps 2, 3 and 4. Step 5 joins their outputs in order with a `cat` command:

```bash
cat waypoints/02_protocol_foundation.md waypoints/03_protocol_intervention.md waypoints/04_protocol_operations.md > waypoints/protocol_complete.md
```

The step also checks the result, updates metadata and displays a summary, but the protocol wording itself comes entirely from the three earlier steps.